**Two requests that look identical in the logs**

A wedding-planning assistant is supposed to reuse its long opening prompt, yet the developer sees that some requests are processed from scratch. She has been pasting pairs of request bodies into a text comparison tool late at night, hoping to spot the difference.

Claude Platform has a feature for this hunt: cache diagnostics, part of prompt caching. Prompt caching reuses a prompt prefix, meaning the opening portion of a request, that was cached from a recent request. When the prefix is not reused, that is a cache miss. Cache diagnostics takes a request, compares it with your previous one, and reports where the prompt prefix changed. The developer gets the location of the change from the platform, and she can go straight to the part of her code that builds that piece of the prompt.